**Is there a quick checklist in Claude's Zoom plugin for a misbehaving Android meeting embed, and where does it live?**

Yes. It is called the Meeting SDK Android 5-Minute Preflight Runbook, and it belongs to the partner-built Zoom plugin for Claude in the GitHub repository anthropics/knowledge-work-plugins. Inside the plugin, the file is `RUNBOOK.md` in the `skills/meeting-sdk/android` folder, so its full path in the repository is:

```
partner-built/zoom-plugin/skills/meeting-sdk/android/RUNBOOK.md
```

The runbook is meant to be used before deep debugging of a Zoom Meeting SDK integration on Android. It walks through the integration surface, credentials, lifecycle order, event handling and cleanup, and then offers quick probes and a short decision tree that maps symptoms to likely causes.